Reaching agents, sessions or memory stores for Claude Managed Agents on Amazon Bedrock (beta) takes a different path depending on the SDK language. C# places them directly under beta, as `client.Beta.Agents`, `client.Beta.Sessions` and `client.Beta.MemoryStores`, and so does PHP, with `$client->beta->agents`, `$client->beta->sessions` and `$client->beta->memoryStores`. Go inserts `Bedrock`: `client.Beta.Bedrock.Agents`, `client.Beta.Bedrock.Sessions`, `client.Beta.Bedrock.MemoryStores`. Java inserts `bedrock()`: `client.beta().bedrock().agents()`, `client.beta().bedrock().sessions()`, `client.beta().bedrock().memoryStores()`.